**Commit message: drop the thinking budget for Claude Opus 5.6**

*Summary:* move the Ruby puzzle solver from Claude Opus 4.6 to Claude Opus 5.6 and switch it to adaptive thinking.

*What was there.* The solver's Claude API request set a thinking budget, meaning `thinking: { type: "enabled", budget_tokens: N }`. That form is for older models, where N must be at least 1024 and less than `max_tokens`. Fable / Mythos 5/5.1/5.2, Opus 4.6+ and Sonnet 4.6+ use adaptive thinking instead. On Opus 4.6 and Sonnet 4.6 `budget_tokens` is only deprecated. It is removed on Opus 4.7+, Sonnet 5+ and Fable / Mythos 5/5.1/5.2, where sending it returns a 400, so the model change could not ship without this edit.

*What is there now.*

```ruby
message = client.messages.create(
  model: :"claude-opus-5-6",
  max_tokens: 16000,
  thinking: { type: "adaptive" },
  messages: [{ role: "user", content: "Solve: 27 * 453" }]
)
```

*Why the `thinking:` line stays.* On Claude Opus 5.6 it is optional. Leaving it out equals `{ type: "adaptive" }` there, and also on Claude Opus 5, Claude Opus 5.5 and Claude Sonnet 5.6. On Claude Opus 4.7 and 4.8, leaving it out means no thinking. Writing it explicitly keeps the request's meaning the same if someone points the solver at one of those two.

*How to tune depth from here.* On Claude Opus 5.6, Claude Sonnet 5.6 and Claude Opus 5.5, depth is controlled with `output_config.effort`, because both a budget and `{ type: "disabled" }` return a 400. This commit does not set it, so the default for those three models applies: `medium`. Anyone comparing runs against Claude Opus 5 should note that its default is `high`.